Generating evidence for SOC 2, HIPAA, GDPR or the EU AI Act, connecting to enterprise SIEM (security information and event management) and observability platforms, and standardizing the audit trail format for tool invocations are all subjects of exploration in the Model Context Protocol (MCP) community. So are patterns tied to one sector, for instance protected health information (PHI) handling and flows scoped by a business associate agreement (BAA) in healthcare. The MCP Enterprise Interest Group groups these under the heading Audit, Observability, and Compliance.